**Chase the admin or go to lunch**

Bea, a technical writer, was blocked in Claude Code while her admin was on a flight. The error said she had hit a spend limit, and it ended with a time:

```text
· your session limit resets 3:45pm
```

That ending changes her options. A spend limit message means the request needed usage credits and those credits reached their limit. When the request needed credits because one of the plan's usage windows ran out, Claude Code also says when that window resets. Access returns at that time without anyone raising the limit, so Bea can wait until 3:45pm.

Running `/usage` shows her plan's windows and when each resets. Waiting applies when the message names a reset time for the plan's window. Otherwise, she asks her admin for a higher limit.